Once the memory tool is in a Claude API request, a Claude 4 or later model such as `claude-opus-5-6` checks its memory directory automatically before starting a task. During the work it stores what it learns in files under `/memories`, and in later conversations it reads those files to continue earlier work. This Python request enables the tool:

```python
client = anthropic.Anthropic()

message = client.messages.create(
    model="claude-opus-5-6",
    max_tokens=2048,
    messages=[
        {
            "role": "user",
            "content": "Help me respond to this customer service ticket.",
        }
    ],
    tools=[{"type": "memory_20250818", "name": "memory"}],
)
```